**Is the audience `api://AzureADTokenExchange`? That's what I typed on the Azure side.**

*Filling in `match.audience` on an Anthropic federation rule for AKS, with v2.0 Entra tokens.*

No. That string is Entra's fixed audience for incoming Kubernetes service account tokens, and it is unrelated to the Claude API audience. For v2.0 tokens, `match.audience` takes the client ID of the app registration you created in your Microsoft Entra tenant to represent the Claude API, the GUID written here as `<APP_ID>`:

```json
"match": {
  "audience": "<APP_ID>",
  "claims": {
    "oid": "9f8e7d6c-1a2b-3c4d-5e6f-...",
    "tid": "<TENANT_ID>"
  }
}
```

The safest method is to decode an Entra token fetched from your pod and copy its `aud` value exactly, because the rule's `audience` must equal it.